**`CLAUDE_CODE_AUTO_COMPACT_WINDOW` in Claude Code cloud sessions**

`CLAUDE_CODE_AUTO_COMPACT_WINDOW` sets the auto-compact window for a Claude Code cloud session. Giving it a smaller window, such as `150000`, makes the session compact its conversation earlier, and this works on any model. The variable belongs in the environment variables of the cloud environment, which is the saved configuration that every cloud session runs in and that also controls network access and setup scripts.